If an attestation on a security control looks different after a script ran, the script's read is not what ended it. Fetching results has no such side effect, however many times it is repeated. A result can still move for other reasons, such as an end date that has come or, for an accepted risk, a current value that Anthropic reworded. The read that leaves attestations alone is the Compliance API's Security posture call, `GET /v1/compliance/organizations/{organization_id}/security_posture`.